Holding a firm line on AI use is easier for a teacher who has spelled out where the line is. An educator who states plainly which uses of AI they accept and which they refuse has values to lean on when keeping their non-negotiables. This guidance comes from Lesson 8 of AI Fluency for K-12 Educators, a course offered on Claude Academy.